**Q: I want to publish the session transcript alongside my claude-code-playground entry. It's really long. Would skimming it be enough?**

Skimming doesn't satisfy the rule. The pre-flight checklist in anthropics/claude-code-playground (`_template/PREFLIGHT.md`) says that if a transcript is published, it must have been read end to end and checked against all of the checklist items that come before that one. Those earlier items include the bans on secrets, tokens, API keys, credentials and internal email addresses; on internal codenames, go-links, internal hostnames and Slack links; on customer data, internal metrics and evaluation results; and on using or mentioning unreleased models or features. The requirement applies only when a transcript is published. The README template asks contributors who can't share one to say why not.